**I assumed the claim charts in the claude-for-legal FTO triage include a full doctrine-of-equivalents analysis. Do they?**

They don't. For each independent claim of each selected patent, the `fto-triage` memo in Anthropic's ip-legal plugin quotes the exact claim text, marks each element yes, no or possibly with a stated basis, and gives a literal read: every element maps, one or more elements do not clearly map, or claim construction is dispositive on an element. The doctrine of equivalents, which asks whether an element that is not literally present differs only insubstantially, appears only as a flag, and a plausible equivalents read needs attorney construction. Indirect (induced or contributory) and divided infringement are likewise flags only, and any read that depends on those theories needs attorney analysis.